**Q: Code review comment on my Claude migration PR says the loop must be "append-only." What does that actually require of me?**

It means the conversation history only grows at the end. After each Claude API response, add the assistant turn to the history in exactly the form the API returned it, thinking blocks included, and send those blocks back unchanged on later requests. Don't trim, reformat or reconstruct the turn first.

This is recommended when migrating to current Claude models, and the stakes are concrete on models with preserved thinking. There, editing earlier messages, rebuilding the system prompt or tools, or summarizing old turns in place invalidates each later thinking block and can lead to a 400 error. Mid-conversation system messages and server-side context management replace those edits.